A self-storage operator is adding edit and remove buttons to a PHP admin page that lists the service keys Claude uses from Slack. The developer needs to know whether every row should get them.

Some shouldn't. A Claude Tag Bundle can contain read-only credentials, which the Claude Tag API can't update or delete. Credentials of a type that the API can't add are one example. Each credential reports this in its `read_only` field, which is `true` for those entries. The spelling depends on the SDK: `readOnly` in PHP and Java, `ReadOnly` in C# and Go. The page can hide both buttons when `readOnly` is `true`, and tell the admin that a read-only credential is deleted in claude.ai. The Claude Tag API is in beta and available to Claude Enterprise organizations only.